**Rule-Based Scanners and Claude Security Compared**

Anthropic contrasts its product Claude Security, whose scans run on Claude Mythos 5.1, with traditional security tools. The comparison below gives Anthropic's own characterization of both.

| Question | Traditional tools | Claude Security |
|---|---|---|
| How is code examined? | Often by rule-based pattern matching | By reasoning through code like a skilled security researcher |
| What gets caught? | Known vulnerability patterns | Also complex, multi-component vulnerability patterns that traditional scanners might not detect |
| What does it draw on? | Rules that describe known patterns | Git history, data flows traced across files, context, and business logic |
| What about false positives? | Rates can be high | Each finding passes adversarial verification first |

A false positive is a reported problem that turns out not to be a real vulnerability. Anthropic names two weaknesses of pattern matching: it can produce high false positive rates, and it can miss complex issues.

Against missed issues, Anthropic points to the way Claude Security reads code. It scans in parallel, understands context, and can consult a project's Git history and business logic, with the stated aim of finding real vulnerabilities and generating real fixes.

Against false positives, Anthropic points to validation. Every finding goes through an adversarial verification pass, a step in which Claude challenges its own results before showing them to anyone. According to Anthropic, the outcome is that more real issues get reported and analysts lose less time to false positives.